Subagents running Claude Haiku 5.5 were compared with Claude Opus 5.5 alone at `medium` in Anthropic's October 2026 coding benchmark on Claude Managed Agents. With a delegation prompt for the orchestrator, cost fell 32% (95% interval 29% to 35%) and passes fell 4.2 points (1.3 to 7.1). Without it, cost fell 30% (27% to 33%) and passes 3.3 points (0.8 to 5.8). These are token costs with 5-minute prompt caching, each request priced on its own prompt length. They exclude session runtime and the evaluation's extra check on tool calls; counting that check, the prompted saving is 27% (25% to 30%).